Global registration, in OpenTelemetry for PHP, means finishing an `Sdk::builder()` chain with `buildAndRegisterGlobal()`. The `Sdk` class is `OpenTelemetry\SDK\Sdk`. For the Anthropic PHP SDK, the position of this chain in the program matters: the tracer provider has to be registered before the first Claude API call that should be traced.

```php
use OpenTelemetry\API\Trace\Propagation\TraceContextPropagator;
use OpenTelemetry\SDK\Sdk;

Sdk::builder()
    ->setTracerProvider($tracerProvider)
    ->setPropagator(TraceContextPropagator::getInstance())
    ->buildAndRegisterGlobal();

// Anthropic SDK calls to be traced come after this point.
```